**Q: Users chat with our Claude Managed Agents agent while it triggers a long data export. We want it to stay responsive during the export. What do we turn on, and where?**

Set `async_tools` when you create the session. In Claude Managed Agents (beta), this option lets the agent carry on working and answer messages while slow tool calls run, so your users can keep talking to it with the export still in progress.

The location matters: `async_tools` is supplied at session creation, the `POST /v1/sessions` call that you make on every run. Your client has a part to play too. The session streams events to you, and you answer each tool call as its event arrives.